**Q: I was going to ask Claude Cowork to "summarize this regulation." Is there a better way to word it for a compliance brief?**

Ask for a comparison and for tasks:

```
Read this regulation against our product descriptions and current policies. Draft the compliance brief: what changed from the prior rule, which provisions apply to us and why, and for each what we need to do and by when. Save it to the folder for product and compliance leads.
```

"Against our product descriptions and current policies" makes the brief name your products. "What changed from the prior rule" skips what you already comply with and puts new obligations first. "What we need to do and by when" turns each applicable provision into a task with a deadline. Keep those documents in the working folder.